**Letting Claude read several dashboards at once**

Gathering metrics from more than one analytics tool does not require flipping between tabs by hand. With the dashboards placed together, Claude can read across Amplitude, Mixpanel and other tools at the same time. The sign that access is in place is a green banner. To get there in Claude in Chrome, the browser extension for paid plan users, each dashboard tab is dragged into Claude's tab group.